Effort, the Claude parameter for thinking, tool calling, and self-verification, has a varying effect on research tasks, so measure the model you ship. On DeepResearch Bench II, Claude Fable 5.2 scored 3.3 points higher at `high` than at `low` for 3.2 times the cost, and not measurably higher at `medium` than at `low`. On DRACO, Claude Opus 5.5 scored 13.3 points lower at `low` than at `medium`. Because the models and benchmarks differ, the two results show that the answer varies, not why.